**Rolling out Claude Code on Amazon Bedrock to a team or to CI**

Before a team rollout of Claude Code on Amazon Bedrock begins, the model versions should be pinned, and the configuration should be done through environment variables rather than interactive prompts. The same environment-variable approach works for a CI pipeline or a scripted enterprise deployment. This path is called the manual setup. One person who only wants to sign in with their own Amazon Bedrock credentials takes the other path, the login wizard.